Counter-notices are the step before litigation, in the words of Anthropic's ip-legal plugin, and so a one-page brief for talking with an attorney matters particularly for them. The brief goes to non-lawyer users preparing DMCA notices or counter-notices, and they receive it before the gate on final output clears. This provision belongs to the `/ip-legal:takedown` skill in the anthropics/claude-for-legal repository.